Experiments on a shared agent can stay isolated in Claude Managed Agents (beta). Imagine one teammate starting a session with a different model and an emptied skill list while colleagues keep opening sessions by the agent's ID. The colleagues' sessions see no change, the stored agent keeps its configuration, and no new version appears. This holds because the teammate made the changes through `agent_with_overrides`, whose scope is the single session created by that request.